Overnight, an agent on Claude Haiku 4.5 is supposed to caption a photo agency's whole archive. By morning it has written a closing summary with most folders untouched, even though the surrounding program condenses old conversation automatically to free up space.

That program is an agent harness that compacts context. In a harness that compacts context or saves it to external files, as Claude Code does, Claude might try to bring its work to a close near the context limit unless the prompt explains the setup. The developer adds that explanation:

```text
Your context window will be automatically compacted as it approaches its limit, allowing
you to continue working indefinitely from where you left off. Therefore, do not stop
tasks early due to token budget concerns. As you approach your token budget limit, save
your current progress and state to memory before the context window refreshes.
```